**The Zoom Video SDK endpoint inventory in the Zoom plugin**

The anthropics/knowledge-work-plugins repository on GitHub includes a partner-built Zoom plugin, a Claude plugin for planning, building and debugging Zoom integrations. Inside its `rest-api` skill is a reference file named `video-sdk-api.md`, which calls itself the authoritative endpoint inventory for the Zoom Video SDK API.

That claim rests on where the content comes from. The file mirrors the official Zoom API Hub OpenAPI document for this product area, published at `https://developers.zoom.us/api-hub/video-sdk/methods/endpoints.json`. Its HTTP methods and paths are generated from that document's `paths` object.

Every path in the inventory begins with `/videosdk/`, and every request goes to the base URL `https://api.zoom.us/v2`. The full URL for listing sessions therefore joins the two parts:

```
GET https://api.zoom.us/v2/videosdk/sessions
```

The inventory counts 38 endpoint operations, where an operation is one method applied to one path. These sit on 28 path templates, fewer than the operations because one path can accept several methods. Four tags group them:

| Tag | Operations |
|---|---|
| Byos Storage | 6 |
| Cloud Recording | 6 |
| Sessions | 21 |
| Video SDK Reports | 5 |

Sessions is by far the largest group, with more than half of all operations.

The file also states how it should be used alongside the rest of the skill. It is meant for endpoint discovery and inventory. The `examples/` directory of the `rest-api` skill is meant for orchestration patterns, and the file says not to treat those examples as the canonical source of path names.